**Calling Claude Fable 5.2 on Amazon Bedrock and elsewhere**

To reach Claude Fable 5.2 through Amazon Bedrock, direct requests to `bedrock-runtime`, the only endpoint there that serves the model, and identify the model with an inference profile ID. One example of such an ID is `global.anthropic.claude-fable-5-2`. Everywhere else, including the Claude API, Claude Platform on AWS, Claude Models on Google Cloud and Microsoft Foundry, the plain model ID applies, shown here in Python:

```python
model = "claude-fable-5-2"
```